Marcus has a long Claude Code session open in one terminal window while he refactors a game engine. In a second window he installs an add-on from the command line, and he wonders whether the first window needs a manual refresh before it can use the new tool.

Claude Code 2.1.337 improved this. An open session can now load plugins that were installed by `claude plugin install` in another terminal, without running `/reload-plugins`. Marcus can go back to his first window and skip that command.

The improvement covers a second route as well: plugins installed by a SessionStart hook. If Marcus's team uses such a hook to install its plugins, an open session can load those without `/reload-plugins` too.